A backend developer is writing a weekly report that counts how often colleagues succeed in handing Claude Code their personal GitHub access tokens. His first draft has only "worked" and "didn't work", which hides why attempts go wrong.

The Claude Compliance API feed (`GET /v1/compliance/activities`) is more precise. Each `github_token_import` activity records one attempt to import such a token for Claude Code, and its required `result` field takes one of eight values:

- `"imported"`
- `"failed_internal"`
- `"rejected_feature_disabled"`
- `"rejected_invalid_credential"`
- `"rejected_missing_repo_scope"`
- `"rejected_tenant_not_ready"`
- `"rejected_zdr_policy"`
- `"unspecified"`

He gives each value its own counter. The five that begin with `rejected_` can roll up into a rejected subtotal, while `"imported"`, `"failed_internal"` and `"unspecified"` stay on separate lines.